**Our MCP server introspects tokens. Does the Keycloak realm need anything extra?**

*Hi all, our MCP server asks Keycloak about tokens through introspection. The realm already has a client for our self-hosted Claude Managed Agents deployment. Is that one client enough?*

Introspection calls for a second client. In a realm that accepts workload authorization grants signed by a self-hosted Claude Managed Agents deployment, add an introspection client with **Client authentication** on and **Standard Token Exchange** off.

The client scopes change too. Each client scope that represents one of the MCP server's scopes already has an **Audience** mapper carrying the MCP server's URL. Add a second **Audience** mapper to each, with the introspection client in **Included Client Audience**. An MCP server that doesn't introspect tokens needs neither the second client nor the second mapper.